**Q: Limit check flags a breach. Does Claude have a role after that?**

It does, in the setup described by Anthropic's guide "The AI investment firm." A calculation with exactly one right answer, such as whether a position breaches a risk limit, runs as deterministic code, meaning that the same data always gets the same answer. Claude can write that program and its tests. When the program flags a problem, such as a limit breach, Claude looks into it and explains which trades caused it.